# Briefing: What `commit-push-pr.md` Declares Before Its Task

**Subject.** The file `plugins/commit-commands/commands/commit-push-pr.md` defines the `/commit-push-pr` slash command. It belongs to the Commit Commands plugin (`commit-commands`), published in Anthropic's anthropics/claude-plugins-official repository on GitHub. Two parts of the file come before the task instructions: the frontmatter and the Context section.

**Frontmatter.** The frontmatter is the block of fields between `---` lines at the top of the file. It has two fields:

```
---
allowed-tools: Bash(git checkout --branch:*), Bash(git add:*), Bash(git status:*), Bash(git push:*), Bash(git commit:*), Bash(gh pr create:*)
description: Commit, push, and open a PR
---
```

The `description` field summarises the command as "Commit, push, and open a PR". The `allowed-tools` field lists six patterns, every one of them for Bash. Five cover git commands (`git checkout --branch`, `git add`, `git status`, `git push` and `git commit`), and the sixth covers `gh pr create`. Each pattern ends in `:*`.

**Context section.** Beneath the frontmatter, the file supplies the state of the repository through inline shell commands. An inline shell command is written as an exclamation mark followed by the command in backticks. There are three of them:

```
## Context

- Current git status: !`git status`
- Current git diff (staged and unstaged changes): !`git diff HEAD`
- Current branch: !`git branch --show-current`
```

The first line provides the current status, the second provides the diff covering both staged and unstaged changes, and the third provides the name of the branch that is checked out.

**How the parts relate.** Of the three Context commands, `git status` is the only one that also appears among the six `allowed-tools` patterns. The task instructions that follow open with "Based on the above changes", which points back to this Context section.